**Automated provisioning in Claude organizations with single sign-on**

A Claude Team or Enterprise organization that has single sign-on (SSO) configured manages member provisioning through its Identity Provider. Shareable invite links, which new Team organizations have by default and non-SSO Enterprise admins can switch on, are not available to SSO organizations. Provisioning can be automated in two ways, and both start from assigning people to the Anthropic app in the Identity Provider.

*Just-in-time (JIT) provisioning* creates a person's account automatically the first time they log in. Where a plan has several seat types, that first login gives the user the highest-available type. On a single-seat Enterprise plan, the user receives the Enterprise seat.

*SCIM provisioning* is limited to the Enterprise plan. Once SCIM directory sync is enabled, assigned members are provisioned automatically, up to the total number of seats on the plan. Plans with several seat types hand them out from the highest available to the lowest, and single-seat Enterprise plans give everyone the Enterprise seat. SCIM also handles departures: a person removed from the Identity Provider is automatically removed from Claude.

Under either method, Admins and above can change a member's seat type afterward in Organization settings > Members. To place users directly into a specific role and seat tier, the organization can enable group mappings, which work with both JIT and SCIM.

Automation depends on having free seats. An Owner or Primary Owner must make sure that seats are available before new users can be provisioned. Anthropic recommends watching seat usage and adding seats ahead of need so that the team's access is not interrupted.